**Q: What does a HubSpot CRM search request look like, and what limits will I hit?**

Search is `POST /crm/v3/objects/{type}/search`, and every field of its body is optional:

```
{filterGroups?, sorts?, query?, properties?, limit?, after?}
```

According to the endpoint reference of the hubspot-api skill in Anthropic's claude-tag-plugins repository, `limit` is at most 200, and `sorts` holds one `{propertyName, direction}` entry. Three further constraints apply: filter caps of 5/6/18, a ceiling of 10,000 results, and an eventual-consistency caveat. The skill's `SKILL.md` explains those three, along with the AND/OR semantics of filters, in operation 6 (Search records).